**Worked Example: One Acquisition With the Corporate Legal Plugin**

Suppose a lawyer is staffing a new acquisition and uses Corporate Legal, a plugin from the Claude marketplace. The sequence below is illustrative, and each component acts as the plugin's listing describes it.

At the outset the lawyer runs cold-start-interview with the `--new-deal` flag, which gathers deal-specific context. The component's other mode is the house cold-start interview (request list plus prior memo), and it is modular, identifying applicable practice areas such as M&A, Board & Secretary, Public Company and Entity Management.

Documents begin arriving in the virtual data room (VDR). The lawyer asks "what's new in the data room", one of the trigger phrases for dataroom-watcher, alongside "VDR updates". That component monitors the VDR for new document uploads, flags those that match high-priority categories, and posts closing checklist status on a schedule.

As diligence proceeds, closing-checklist keeps a view of what is blocking close, recording status, critical path and days to close. Because it is self-updating, it takes in new items from diligence findings and schedule builds and tracks their status.

When an update is due, the lawyer says "brief the deal team". The deal-team-summary component aggregates the diligence findings into a briefing suited to its audience. Leadership receives an executive summary, while the team receives a working summary.